**Hi all, I'm testing this for my team and got curious. An email comes in with a label we blocked, someone hits Reply, and the original message is quoted underneath. Is that quoted part still off limits to Claude?**

Only if the reply itself has a blocked label. In Claude for Outlook, sensitivity label blocking stops Claude from reading an email or draft with a Microsoft Purview label that your organization chose to block. Quoted text inside a reply, forward, or draft is not covered, even when it came from a blocked email. The label that counts is the one on the reply, forward, or draft. The feature is available on Enterprise plans, for members signed in with an account in their Claude organization.